**When to use /goal in Claude Code**

`/goal`, the Claude Code command that sets a completion condition, is the right choice when you can describe "done" better than you can describe the steps. Claude keeps working across turns until a fast evaluator confirms the condition, so you supply the end state instead of a procedure. The description must be verifiable from the transcript, since that is the only thing the evaluator reads.